Six months ago, a travel-booking startup began forwarding Claude traces from its search workspace to a monitoring vendor. It has since launched an itinerary chatbot in another workspace, and no traces from the chatbot show up. The admin is considering deleting the whole setup and rebuilding it.

A rebuild is unnecessary. The setup is an OpenTelemetry destination, which receives Claude API spans from the workspaces it covers, and that coverage can be changed after creation. In the Claude Console:

1. Open the OpenTelemetry settings page at https://platform.claude.com/settings/opentelemetry and make sure that the **Workspace** filter shows **All**.
2. Click the destination.
3. Change its **Workspaces** section, for example by selecting the chatbot's workspace.
4. Click **Save**.

The **Workspaces** options are **All**, **Selected**, and **All except**. Switching to **All** would also cover workspaces created later. Changing a destination this way takes the admin role in the Console organization.